`storeconnect-components`, a skill in the StoreConnect Agent Skills plugin from the Claude marketplace, is about reloadable Liquid components and interactivity on a StoreConnect storefront. It covers the `{% component %}` tag along with that tag's reload events. It also covers `{% context %}` state, which survives a reload, and both lazy and deferred rendering.